**Q: Once work is split among subagents, I assume their system prompts can be rough, since each job is narrow and the architecture does the heavy lifting. True?**

No. Anthropic's January 23, 2026 article "Building multi-agent systems: When and how to use them" says that each specialized agent "is only as good as its instructions." A subagent, meaning an agent that a lead agent spawns for a specific subtask, depends on its system prompt just as a standalone agent does.

The article's point is that the prompt engineering best practices that improve a single agent's outputs apply to every subagent's system prompt. It also notes that keeping several specialized agents increases prompt maintenance overhead.